**Ten minutes after a reapply, and the right record ID**

Timing and target both matter when you retry activation of a customer-owned Google Cloud Storage bucket for Enterprise Frontier Safeguards (beta). For timing, a repeated Terraform apply calls for a 10-minute wait before the Admin API activate request goes out again. For target, check whether a failed check's `message` told you to create new External Storage (Anthropic's record of the bucket), because the new one is then what you activate. Both rules apply after a `storage_verification_failed` error.